Auto mode in Claude Code changed in two ways in version 2.1.353. First, it shows Claude the block rules from the user's settings, on every provider, so that Claude runs into them less often. The rules come from these keys:

```
permissions.deny
autoMode.soft_deny
autoMode.hard_deny
```

Second, the prompt that follows a blocked command shows Claude's description of that command, and it comes up only when auto mode gives a reason for the block.